**Are any safety limits in the Claude for Financial Advisors plugin actually structural, or is it all prompts?**

A few are structural. The plugin's skills and agents are instructions, not code, and only some guardrails come from limits on which tools a subagent can use. Two are named in the README of anthropics/claude-for-financial-advisors. The subagents that parse files are allowlisted to read-only tools. The subagents that read from connectors, the third-party links to systems the advisor's firm already uses, are denied shell, file-write and web tools. The remaining guardrails, such as advisor approval before any write, work because the model follows them, and the runtime does not enforce them.